Security Center on Claude Enterprise is guidance, and Anthropic states its limits directly. The page, which shows where an organization's security settings stand, is based on Anthropic's configuration best practices. It is not a certification, and it does not guarantee compliance with any law or standard.